Marta runs a group of Linux build servers that engineers reach over SSH from Claude Desktop. Two desktop builds appeared on the same day, and she needed to know whether they asked for different things from her hosts.

They listed the same versions. Claude Desktop v20.10192.0 and its update v20.10192.1, both dated 2026-12-29, bundled Claude Code 2.1.358. For administrators of SSH hosts, both releases named SSH helper version b1ed95ffed62b0c8bc4407649cafdd5df48a5df8 and SSH host launcher contracts 1 (sessions) and 2 (plugin commands). Version 20.10192.1 was an update to 20.10192.0, and the release notes of 20.10192.0 applied to it too. Marta could therefore record one Claude Code version, one helper version and one pair of contract numbers for both builds, and read the 20.10192.0 notes to learn what either build changed.